Setting up a Claude Code self-hosted environment takes four basic steps: install Claude Code, create an environment, start a runner, and route a first session to it. The environment is a named destination for cloud sessions, which the organization creates in claude.ai admin settings. The runner is a program on a host inside the organization's network that executes those sessions. A cloud session is any session that runs somewhere other than the developer's machine. Self-hosted environments are in public beta on Team and Enterprise plans and are off by default.